**Does `example.*` work as a pattern in Claude Code's sandbox domain lists?**

It doesn't. A `*` placed inside a name or at its end, as in `example.*`, matches nothing, so that entry in `sandbox.network.allowedDomains` pre-allows no host for sandboxed commands. The wildcard form that works puts the asterisk at the front: `*.example.com` matches subdomains of `example.com`.

The blocking list, `sandbox.network.deniedDomains`, uses the same wildcard syntax, so `example.*` blocks nothing there either. When you want several names that differ in their endings, write each one as its own entry. To cover a domain along with its subdomains, list both `example.com` and `*.example.com`.